**Q: All my cells come from one batch. How should I pick variable genes before scvi-tools?**

Work on a copy. For single-batch data, the scvi-tools skill in Anthropic's Bio-Research plugin, in its data preparation reference, normalizes a copy only for selecting highly variable genes (HVGs), then transfers the resulting annotation back to the original AnnData object:

```python
adata_hvg = adata.copy()
sc.pp.normalize_total(adata_hvg, target_sum=1e4)
sc.pp.log1p(adata_hvg)

sc.pp.highly_variable_genes(
    adata_hvg,
    n_top_genes=2000,
    flavor="seurat"  # or "cell_ranger"
)

adata.var['highly_variable'] = adata_hvg.var['highly_variable']
```

Either `flavor="seurat"` or `flavor="cell_ranger"` is offered. The normalization and log transform touch only `adata_hvg`, and just the `highly_variable` column returns to `adata`.